A value of "1250" in a Claude Enterprise skill usage row means $12.50, because the amounts are expressed in cents and sent as decimal strings. Code that parses them should divide by 100 for dollars and allow for fractional cents in `estimated_overage_spend`. The same minor-unit format applies to `attributed_list_price`. A row with at least one amount shows "USD" as its uppercase ISO-4217 `currency`, and a row with neither shows null. These fields belong to Get Skill Usage, the beta Claude API endpoint `GET /v1/organizations/analytics/skills`, which requires the `read:analytics` scope.